The compare-gadgets skill belongs to the Gadget Flow plugin in the Claude marketplace. It takes two to five Gadget Flow products and compares them side by side on price, availability, brand, site score and specifications. The listing gives its intended triggers as a person asking to compare gadgets, asking "which is better", or phrasing a question as "X vs Y".